**A partner company handed us a saved Claude conversation, thinking blocks included. Could their account status ever affect our calls?**

It can affect the reasoning Claude works from, but the call still succeeds. Thinking blocks hold Claude's reasoning from earlier turns, and your code sends them back with the history. If another account generated those blocks and has since lost its good standing, the API can discard them. Your request goes through, and the model replies without what those blocks contained.

This applies to requests to Claude Fable and Claude Mythos models, Claude Opus 5.6, Claude Opus 5.5, Claude Opus 5, Claude Sonnet 5.6, Claude Sonnet 5.5, and Claude Haiku 5.5.